**Layering several Claude Code hooks in one configuration**

Multi-layered protection and automation comes from placing several hooks in a single JSON configuration. One event can hold more than one entry: PreToolUse can carry a prompt hook matching "Write|Edit" ("Validate file write safety") beside another matching "Bash" ("Validate bash command safety"). A Stop prompt hook with matcher "*" adds "Verify tests run and build succeeded", and a SessionStart command hook runs:

```bash
bash ${CLAUDE_PLUGIN_ROOT}/scripts/load-context.sh
```

This four-hook example appears under the heading "Pattern Combinations" in references/patterns.md of Anthropic's plugin-dev plugin for Claude Code.